**Who to ask, and what to run, when no data may be retained**

Needing zero data retention on Amazon Bedrock calls for two actions before upgrading to Claude Opus 5.6. Ask your account team whether you qualify, and leave your workload on Claude Opus 5.5 until confirmation comes from the AWS or Anthropic account team. Without qualifying, Opus 5.6 requires data to be retained for 30 days. That requirement applies to a category of Claude models that includes Opus 5.6, known as Covered Models.